**Q: I'm drafting a runbook for Claude customer-owned storage on Google Cloud. What's the sequence with the Admin API, and where does the Console route differ?**

For customer-owned storage under Enterprise Frontier Safeguards (beta), the Admin API route for a Google Cloud Storage bucket has five steps:

1. Register the bucket with the Admin API.
2. Download `customer-bucket-setup-gcs.tf` from the Claude Console.
3. Run `terraform init`, then `terraform apply`.
4. Wait 10 minutes for the grants to take effect.
5. Activate the bucket with the Admin API.

Step 2 needs the Console even on the API route, so give that step to someone who can sign in there. If you do the setup in the Claude Console instead, the 10-minute wait still applies. The final step is then to click **Test setup** and wait for **Ready**.